**Q: My teammate says I can export my Claude Desktop data for my new computer, but my Import & export page has no Export button. What am I missing?**

Start by updating Claude Desktop, because moving data between computers on Claude for Government needs version 6.6395.0 or later. If **Settings > Import & export** still has no **Export** button after the update, ask your administrator. The button is the sign that your organization allows the move, which a tenant administrator or organization owner enables with the **Export and import between computers** switch in the admin portal. When the organization doesn't allow it, your IT administrator can copy the data instead, before you use Claude on the new computer, since that copy replaces any Claude Desktop data already there.